The `fto-triage` skill in the ip-legal plugin of Anthropic's claude-for-legal repository covers the case where the user has no patent search tool. If neither Solve Intelligence nor a patent-research MCP is listed as available, the skill tells Claude to say so explicitly in the freedom-to-operate triage. It also adds a prohibition: "Do not infer patents from model knowledge and present them as search results."